If Claude asks to export skills just before checking your layout on an iPhone Duo simulator, agreeing affects more than one project. The destination is your personal skills folder, and Claude Code loads the exported skills from there in your other projects too. The question may come up in Claude Code Desktop while you use the iOS Simulator pane, a macOS public beta. The skills on offer are Xcode's agent skills, which come with Xcode as guidance for coding agents and include one about preparing an app's layout for the iPhone Duo.